**Unblocked does not mean allowed for PHI**

Requests to `/v1/messages` that include the browser use tool are not blocked, even though HIPAA readiness doesn't cover that tool. An organization with HIPAA readiness enabled therefore can't treat the absence of a `400` error as permission to send protected health information (PHI). What decides the question is the rating: PHI must not pass through any Claude API feature that the eligibility tables mark "No" for HIPAA.